Agent Skills for document generation are among the capabilities a team gains by leaving Amazon Bedrock for Claude Platform on AWS. They produce PowerPoint, Excel, Word and PDF documents. The same move brings code execution, which runs in a sandbox that Anthropic manages. It also opens more Claude API beta features, enabled through the `anthropic-beta` header and bounded by the platform's feature limitations.